The support article at https://support.claude.com/en/articles/15425996-data-retention-practices-for-covered-models, titled "Data retention practices for Covered Models", gives the procedure for using Covered Models on Microsoft Foundry with 30-day retention. Covered Models are the models that require 30-day data retention unless a customer qualifies to use them with zero data retention. Foundry customers follow this article and do not follow the steps written for Claude Console.